**Q: Looking at the Explanatory Output Style plugin, it seems like injecting instructions at session start is more or less what CLAUDE.md does. Am I reading that right?**

Yes, and the plugin's README in Anthropic's `anthropics/claude-plugins-official` repository makes the same comparison. It describes the SessionStart hook pattern, in which a hook injects additional instructions into every Claude Code session, as "roughly equivalent to CLAUDE.md." The word "roughly" is part of the claim, and the README goes on to name two differences. The hook pattern is more flexible, and it allows for distribution through plugins. The Explanatory Output Style plugin is an instance of that second point, since it ships its educational instructions as an installable plugin.